Two kinds of Java request fail with a 400 on Claude Opus 5.5, Claude Opus 5.6 and Claude Sonnet 5.6: one that asks for no thinking and one that assigns thinking a token budget. These models think on every Claude API request, and that cannot be switched off. The no-thinking request is the one carrying `ThinkingConfigDisabled`, and it is refused whether effort is `LOW`, `MAX` or anything between. The budget request is the one built with `ThinkingConfigEnabled.builder().budgetTokens(N)`.